Qodo selected Claude after an evaluation of multiple AI models on real-world developer workflows: code generation, test creation, refactoring and issue resolution. Anthropic's customer story on Qodo says Claude consistently delivered superior results in those tests, without naming the model version tested. Avishay Bikowsky, Product Manager at Qodo, reported the same outcome on the SWE Bench benchmark: "For SWE Bench, we tested multiple models and Claude consistently outperformed."